Claude Code allows 5000 milliseconds by default to flush pending OpenTelemetry spans, and 2000 milliseconds for the OpenTelemetry exporter to finish when shutting down. Each wait has its own environment variable. The span flush is governed by `CLAUDE_CODE_OTEL_FLUSH_TIMEOUT_MS`, while the exporter's time at shutdown is governed by `CLAUDE_CODE_OTEL_SHUTDOWN_TIMEOUT_MS`. Because OpenTelemetry monitoring reads its variables once at startup, values saved in a settings file take hold after a relaunch.

```json
{
  "env": {
    "CLAUDE_CODE_OTEL_FLUSH_TIMEOUT_MS": "8000",
    "CLAUDE_CODE_OTEL_SHUTDOWN_TIMEOUT_MS": "3000"
  }
}
```